To scrape a Claude Code self-hosted environment (public beta, Team and Enterprise plans) with Prometheus, target port 8080 unless you changed `--health-port`. Both processes listen there: the runner, which executes cloud sessions on your hosts, and the autoscaling orchestrator, whose `/healthz` and `GET /metrics` use one port. Orchestrator data is recognizable by the prefix `claude_code_self_hosted_orchestrator_`. When you need an instance's version, environment ID, UUID or hostname, read the labels `version`, `pool_id`, `orchestrator_uuid` and `hostname` on a series whose value never changes from `1`: `claude_code_self_hosted_orchestrator_info`.